**TODOs 5 and 6: memory and outcomes in the Research Desk workshop**

TODO 5 and TODO 6 are the two stubs for Act 3 of Anthropic's Research Desk workshop on Claude Managed Agents. TODO 5 attaches the desk's shared memory store at the moment an analyst session is created, teaching that "Memory is a mounted resource with instructions, not magic". TODO 6 implements the kickoff event shown below. Its lesson concerns outcomes: the developer describes what done looks like, adds a rubric, and lets the platform grade.

```
user.define_outcome
```